Whether an organization can retrieve a Plugin through Anthropic's API depends on what kind of organization it is. It has to be a Claude Enterprise organization, and it must not have HIPAA readiness enabled. A Claude Platform (Claude Console) organization does not qualify. These conditions govern the whole Plugins API, so they also apply to Get Plugin, the `GET /v1/organizations/plugins/{plugin_id}` endpoint.